Tunnel removal in Claude Enterprise permanently takes an MCP tunnel out of service, and two roles share it. An Owner (Owner or Primary Owner) handles the claude.ai side by removing the connectors and archiving the tunnel. The operator handles the infrastructure side, running the stop commands and the credential-deletion commands on every install of the tunnel stack. As long as removal hasn't happened, the stack goes on running, and the tokens and certificate authority (CA) stay on the cluster or host.